**Fetching a batch with a gcloud access token**

For a developer whose credentials come from the gcloud command line, the batch lookup authenticates with a printed access token in the `Authorization` header:

```bash
curl https://claude.googleapis.com/v1/projects/$ANTHROPIC_GOOGLE_CLOUD_PROJECT/locations/global/workspaces/$ANTHROPIC_GOOGLE_CLOUD_WORKSPACE_ID/invoke/v1/messages/batches/$MESSAGE_BATCH_ID \
    -H 'anthropic-version: 2026-10-21' \
    -H "Authorization: Bearer $(gcloud auth application-default print-access-token)"
```

Both the project and the workspace ID sit in the URL path here, and the example sends no workspace header. The command is the Google Cloud (Anthropic managed) version of Retrieve a Message Batch from the Claude API's beta reference.